**Q: I'm setting up self-hosted sandboxes for Claude Managed Agents on our Kubernetes cluster. We already have an older `ant` release vetted internally. Can I build the sandbox image with that one?**

Only if it is 1.32.0 or later. The worker in the Kubernetes recipe for Claude Managed Agents self-hosted sandboxes, the one installed with the `cma-sandboxes` Helm chart, needs version 1.32.0 or newer of the `ant` CLI. `ANT_VERSION` selects the `ant` release that goes into the image. Set it to something older and you still get an image, but the worker inside it refuses to start. Check the version number of your vetted release first, and move to 1.32.0 or newer if it falls short.